**`DISABLE_TELEMETRY`, `DO_NOT_TRACK` and `CLAUDE_CODE_DISABLE_NONESSENTIAL_TRAFFIC` in API requests**

`DISABLE_TELEMETRY`, `DO_NOT_TRACK` and `CLAUDE_CODE_DISABLE_NONESSENTIAL_TRAFFIC` gained an added effect in Claude Code 2.1.359, released January 5, 2027. With any one of the three set, the requests that Claude Code sends to Anthropic's API were changed to leave out details used only for analytics. Tool run times were the example named in the release.